Programmatic Tool Calling (PTC), where Claude writes code that calls tools in the Claude API's code execution environment, can be adapted to several kinds of work. Suggested use cases are financial data analysis and reporting with sequential lookups, multi-entity health checks that depend on initial scan results, and large file processing with metadata, including CSV, JSON and XML parsing. Two more are database query result aggregation with follow-up queries and batch API operations with conditional logic based on initial results.